Timing separates the files of Anthropic's example PDF Agent Skill, stored in a `pdf/` directory. The main instructions arrive as soon as the Skill is triggered, and they are in `SKILL.md`. A form-filling guide, an API reference and usage examples wait until they are needed; these are `FORMS.md`, `reference.md` and `examples.md`. A utility script is executed instead of being loaded, which is the case for `analyze_form.py`. It shares the `scripts/` folder with a form filling script named `fill_form.py` and a validation script named `validate.py`.